**Q: I passed `--base-url` to `ant` while on Claude Models on Google Cloud (Anthropic managed) and nothing changed. How do URL overrides work there?**

On this platform, the Anthropic-operated Claude API reached through a Google Cloud project, the `ant` CLI (use 1.43.0 or later) uses neither `--base-url` nor `ANTHROPIC_BASE_URL`. The overrides that take effect are the flag `--google-cloud-base-url` and the variable `ANTHROPIC_GOOGLE_CLOUD_BASE_URL`.

Treat them with care, because the URL you give receives your Google token. A value left over from earlier work would redirect requests and hand the token to that address. Unless you intend the override, clear it:

```bash
unset ANTHROPIC_GOOGLE_CLOUD_BASE_URL
```